Rocket was experimenting with Anthropic's Agent SDK for future capabilities when Anthropic published its case study of the website generator, though those plans were still in early stages. CEO and co-founder Vishal Virani described the company's use of Anthropic's offerings this way: "We are using almost everything in the Anthropic system." He also said Rocket doesn't want its users to carry the cognitive load of entering more and more prompts to get a result.